A person's name, a role like general counsel or Chief Privacy Officer, or the words "I decide myself" are all acceptable answers to one setup question about escalation in AI governance work. The question asks where a matter goes when it needs senior sign-off: a vendor AI contract raising training-on-data or liability problems, a proposed AI use missing from the registry of known use cases, a regulatory gap awaiting a decision, or anything beyond the user's own authority. Claude asks it while running the cold-start-interview skill of the ai-governance-legal plugin, which Anthropic publishes in its claude-for-legal repository.